Before a feature or model capability joins the standard Claude API, developers may already be able to try it in experimental form. The mechanism that grants this access is the beta header. Claude Managed Agents webhooks show the pattern: these notifications of major state changes are still in beta, on the Claude API and on Claude Platform on AWS, and the beta header required for them is `managed-agents-2026-04-01`.